`sandbox.credentials.allowPlaintextInject` is a Boolean Claude Code setting, read from user or managed settings only, with a default of `false`. When `true`, Claude Code allows `mask` substitution, the sandbox proxy's insertion of a masked credential's real value, on plain HTTP requests as well as TLS-terminated HTTPS. On plain HTTP the upstream identity is unverified and the credential travels in cleartext, so leave it off outside trusted test networks.

```json
{
  "sandbox": {
    "credentials": {
      "allowPlaintextInject": true
    }
  }
}
```